`model_binding_mismatch` is how the Claude API reports the model check for preserved thinking. The model check asks whether the model now reading a replayed thinking block reads blocks from the model that produced it. It is separate from the prefix check, which asks whether the conversation before the block is unchanged. Changing the request's `model` field mid-conversation triggers the model check and does not fail the prefix check, since `model` is not part of the compared prefix.